`Claude Code didn't find that address` and `Claude Code couldn't check this address` stop `claude mcp add --web`, the Claude Code command that adds a remote MCP server to claude.ai as a connector. On a Team or Enterprise plan, look at claude.ai/customize/connectors. If the connector is listed, connect it, then run `/reload-plugins` or start a new session. If not, ask an Owner to add it in Organization settings > Connectors, or add it there if you can, and rerun the command. For `claude.ai doesn't list`, rerun it once your organization has added the connector.